**Sensitivity tables in the dcf-model skill**

Anthropic's financial-services repository on GitHub includes a skill named dcf-model, which instructs Claude in building discounted cash flow (DCF) valuation models in Excel. A sensitivity table in such a model shows how the implied share price changes across combinations of two assumptions, such as the weighted average cost of capital (WACC) and terminal growth. The skill requires every cell of these tables to hold a formula that recalculates the full DCF for that cell's particular pair of assumptions. Approximations, placeholder notes and blank cells are all rejected.

Terminology comes first. In the skill's definition, a sensitivity table is a simple grid with a formula in each cell. It is a different thing from Excel's Data Table feature (Data → What-If Analysis → Data Table), which the skill describes as a specific Excel tool that can't be used. A note asking the user to run Data Table needs manual intervention, so the delivered model would be neither immediately usable nor client-ready.

Shortcut formulas are forbidden too:

```
// WRONG - Linear approximation
B97: =B88*(1+(0.096-0.116))

// WRONG - Division shortcut
B105: =B88/(1+(E48-0.07))
```

Both apply a simple math adjustment to another cell and never recalculate the DCF. Since the relationships involved are not linear, the results are inaccurate.

The skill also names the excuse that leads to unfinished tables: "Writing 75+ formulas feels complex, so I'll leave a note for the user to complete it manually." Claude is told to reject it. The count comes from three 5×5 tables of 25 cells each, and the skill calls the 75 formulas a required part of the deliverable. A Python loop with the openpyxl library writes them easily, because each formula follows one pattern with the row and column values substituted.